Claude Docs lets four kinds of recipient save a copy of most docs shared with them: viewers, commenters, editors, and people invited from outside the sharer's organization. Each of them does this by exporting the doc. A person who can only view or only comment is included alongside a person who can edit. Anthropic described this behavior in its December 2, 2026 update.